Claude Code was, by Anthropic's account on January 29, 2026, involved in most of the code its own engineers wrote. Anthropic reported that across its teams, 70–90% of code was being written with Claude Code assistance. The figure appeared in the company's announcement of contribution metrics, the Claude Code feature that tracks pull requests shipped and code committed with Claude's help.